**Reworking a strict launch script before an update**

Years of caution left Hana with shell scripts around Claude Code and `git` that forward only a handful of arguments and variables. They run on her company's Claude Code self-hosted runners (public beta on Team and Enterprise plans), which she is about to update to v2.1.345 or later.

These wrapper scripts need review first. A wrapper for Claude Code or for `git` should pass on every argument that she doesn't block on purpose, and every environment variable except her own secrets.

The rule differs if sessions use her own API key or an LLM gateway. In that case she keeps the Claude Code wrapper's list of variables, and adds `CLAUDE_CODE_IGNORE_PERSISTED_TRUST` along with the variables that the v2.1.339 and v2.1.341 entries name. She also updates any copy of Claude Code that the wrapper starts.